**Send Events endpoint in Claude Managed Agents**

`POST /v1/sessions/{session_id}/events` is the Send Events endpoint of Claude Managed Agents, a beta API. It delivers events, such as a user message, to a session. The `session_id` path parameter is a string that identifies which session receives them. On the Claude API the host is `api.anthropic.com`, so the complete address, with the session ID held in a shell variable, is:

```
https://api.anthropic.com/v1/sessions/$SESSION_ID/events
```

The events themselves go in the `events` array of the request body.